A pinned chat or task in Claude Desktop can still disappear once an administrator sets a retention period in third-party mode, since pinned sessions are deleted like others. The removal may begin shortly after the period reaches the app. What counts as use is opening the session or a project, although older versions of the app do not count that. These rules apply to the managed-configuration keys `chatSessionRetentionDays`, for chats, and `taskSessionRetentionDays`, for tasks.